# Loud and quiet changes in `@anthropic-ai/sdk` v1 credential handling

Some effects of moving TypeScript code to v1, which uses Claude API version `2026-10-21`, surface as exceptions. Others change which credential is used without stopping the program. Sorting them shows where to look.

## Loud: an error is thrown

- **A missing profile.** When the lookup reaches `ANTHROPIC_PROFILE` and it names a profile that does not exist, the client's first request throws an `AnthropicError`. v0 skipped it. Calling `loadConfig()` with no argument follows the same lookup order and throws the same error.
- **The wrong kind of credential on a platform client.** The AWS, Bedrock, and Foundry clients and `AnthropicVertex` accept only their platform's credentials and throw an `AnthropicError` for an option they do not authenticate with. `AnthropicGoogleCloud` already did this. The doc comment on each constructor lists the rejected options.

## Half-loud: a warning is logged

With no credential in code, the client uses the first match among `ANTHROPIC_API_KEY`, `ANTHROPIC_AUTH_TOKEN`, the profile named by `ANTHROPIC_PROFILE`, the workload identity federation variables, and the active profile on disk. If the first two are both set, the key is chosen and one warning appears. The Python `anthropic` SDK v2 shares this order and this warning.

## Quiet: the ranking moved

The active profile is the one that the `active_config` file names, or `default` otherwise. It is now last, below the federation variables, whereas v0 placed it above them. A machine with both switches to federation after the upgrade. Python has the same shift: v1 preferred the active profile when `ANTHROPIC_CONFIG_DIR` was set or an `active_config` file existed, and in Python v2 setting `ANTHROPIC_PROFILE` keeps that profile in use.